# Handover memo: the release script and what it can't do yet

You are taking over our Python script that talks to a Claude Managed Agents session created with `async_tools={"type": "enabled"}`. With that setting the agent doesn't pause for open tool calls, so we answer each call when its event arrives.

**Structure.** One loop reads events and hands work off. Approvals and custom tool runs each get their own thread, and each thread sends its own reply. Keep slow work out of the loop, or a long build will stop us from reading the stream.

```python
threading.Thread(target=confirm, args=(event,), daemon=True).start()  # approval
threading.Thread(target=run, args=(event,)).start()                   # custom tool
```

Here `confirm` asks for a decision and `run` executes the tool. The `daemon` difference is deliberate: at exit, a tool that is running completes first, and a prompt that nobody answered doesn't delay us. `confirm` holds a shared `threading.Lock()` named `approval_lock` while it asks, so the operator sees prompts singly.

**Sending.** Confirmations and tool results all pass through one helper built on `client.with_options(max_retries=100)`, since the call waits until it is answered. Only the first `user.message` is sent with an ordinary `client.beta.sessions.events.send`.

**Known limits.**

1. The record of handled event IDs is an in-memory set, and a restart erases it. To run each call once across restarts, store each call's event ID before starting it, and its result before sending it, somewhere that outlives the process.
2. The script handles one turn at a time, and only on a session that the same process created.
3. After a reconnect it can start a call whose subagent thread has already terminated. Tracking `session.thread_status_terminated` lets it drop such calls.